**Providers where conversations reach Anthropic-operated infrastructure**

Four provider choices send conversation content from Claude Desktop on third-party (3P) to infrastructure that Anthropic operates: Microsoft Foundry, the Claude API, Claude Platform on AWS, and Claude Models on Google Cloud (Anthropic managed). With Microsoft Foundry, the reason is that an Anthropic-operated service runs the Claude models that sit behind the organization's inference endpoint. Cutting off the app's telemetry and logs does not alter this path, so it holds even under the Locked down security profile.